**Q: How do I create a Salesforce parent record together with its children in one request, and is there something for running several transactions at once?**

For a parent with nested children, use `POST /composite/tree/{type}`. The salesforce-api skill in Anthropic's claude-tag-plugins repository gives it two limits: up to 200 total records, counting parents and children together, and 5 levels deep. The request body uses `records[]`, with `attributes.referenceId` on the records and nested relationship arrays holding the children.

For several transactions in one request, the Salesforce REST API offers `POST /composite/graph`. It runs multiple composite graphs in a single call, and each graph is its own transaction.